**Q: Yesterday Claude Science talked to my WSL Ubuntu over SSH just fine. I rebooted my PC and now it can't connect. What am I missing?**

Open Ubuntu again, which you need to do after every restart when Claude Science connects to Ubuntu in Windows Subsystem for Linux (WSL 2) over SSH. The Ubuntu window must also remain open while Claude works, although minimizing it is fine.

If Claude still can't connect over SSH, check the address by running this in the Ubuntu terminal:

```bash
hostname -I
```

Compare the result with the SSH host you entered in the Claude desktop app, which has the form `username@address` with your Ubuntu username.